`user.created`, `user.updated`, `user.deleted`, `user.activated` and `user.deactivated` make up the user events group in the webhooks reference of the Zoom plugin, a partner-built Claude plugin in anthropics/knowledge-work-plugins. These five are webhook events, messages that Zoom sends when an action occurs. They report, in order, that a user was created, updated, deleted, activated or deactivated.